The owner of a bicycle repair shop spends her days at the workbench and cannot stop to tell an AI what to do each time a routine customer question arrives. What she pictures is setting it up beforehand and having it act for her while she works. She wants a name for that arrangement so she can explain it to her business partner.

In Claude Academy's course "AI Fluency: Framework & Foundations", the name is Agency. The lesson "Why do we need AI Fluency?" defines Agency as configuring AI to work independently on your behalf. The person's part is to establish the AI's knowledge and behavior patterns, so the shop owner would be deciding what it knows about her business and how it should act. Agency is one of three ways of engaging with AI in the lesson, alongside Automation and Augmentation.